**Q: Zoom Video SDK joins failing. Signature comes from our server. What to check?**

Check two things about that signature. The Zoom plugin in Anthropic's knowledge-work-plugins repository has a reference called "Forum-Derived Top Questions (Video SDK)", and when joins fail it says to confirm signature expiry and clock skew. Expiry means checking whether the signature has already expired by the time the client tries to join. Clock skew means a difference between the clocks involved. Both checks appear under the reference's heading on signatures, which it calls a common failure point. The same heading also requires server-side generation, which you already have, and forbids shipping `sdkSecret` to clients.